**How to run the Managed Agents MCP server locally**

The `managed-agents/mcp-server-typescript` quickstart in Anthropic's claude-quickstarts repository lets Claude Code or Claude Desktop drive Claude Managed Agents through MCP (Model Context Protocol) tools. These steps set it up over stdio.

**1. Authenticate and create the environment (one time).** The server needs one resource, an environment, because `sessions.create` takes an `environment_id`. The file `environment.yaml` defines it.

```bash
ant auth login            # or: cp .env.example .env and set ANTHROPIC_API_KEY
printf 'CLAUDE_ENVIRONMENT_ID=%s\n' \
  "$(ant beta:environments create --transform id --raw-output < environment.yaml)" >> .env
```

**2. Make sure agents exist.** The server creates no agents. It drives those already in the workspace, which you create and update with the `ant` CLI, the Console, or another quickstart's `./agents/setup.sh`. If the workspace has none, run that script in `../slack` or `../chat-sdk`. You can optionally list the IDs that should be reachable in `ALLOWED_AGENT_IDS` in `.env`.

**3a. Register with Claude Code.**

```bash
claude mcp add managed-agents -- bun --env-file="$PWD/.env" run "$PWD/src/server.ts"
```

**3b. Or register with Claude Desktop.** On macOS, add this entry to `~/Library/Application Support/Claude/claude_desktop_config.json` and restart Desktop. Use absolute paths. Desktop reads neither your shell's environment nor `.env`, so the values belong in the `env` block.

```json
{
  "mcpServers": {
    "managed-agents": {
      "command": "/absolute/path/to/bun",
      "args": ["run", "/absolute/path/to/managed-agents/mcp-server-typescript/src/server.ts"],
      "env": {
        "ANTHROPIC_API_KEY": "<your key>",
        "CLAUDE_ENVIRONMENT_ID": "<from step 1>"
      }
    }
  }
}
```

**4. Test.** In a new chat, ask: "list my managed agents, start a session with the first one, and relay this message to it: hello."